During a reorganization at a media company, a designer moved from the brand team to the product team in the middle of a Wednesday. The people-operations analyst wonders which team's Claude activity report will include her, and whether her earlier days will shift to the new team.

The Get Activity Summaries endpoint (`GET /v1/organizations/analytics/summaries`), in the Claude API's beta organization analytics, settles this with time-of-usage attribution. Its `rbac_group_id` filter, which scopes results to an RBAC (role-based access control) group, matches users who held the group at any point during each UTC day.

Days when the designer held only the brand group match the brand filter. If she held both groups within one UTC day, she matches each group's filter for that day. The endpoint requires a Claude Enterprise plan and an API key with the `read:analytics` scope.